After adding a `cache_control` marker to a Claude API request, a Ruby developer can check whether the prompt cache is being hit by inspecting the response. The Anthropic Ruby SDK reports this through the message's usage data. Two fields matter for the check: `message.usage.cache_read_input_tokens` and `message.usage.cache_creation_input_tokens`.

```ruby
message = client.messages.create(
  model: :"claude-opus-5-6",
  max_tokens: 16000,
  system_: [
    { type: "text", text: long_system_prompt, cache_control: { type: "ephemeral" } }
  ],
  messages: [{ role: "user", content: "Summarize the key points" }]
)
puts "read: #{message.usage.cache_read_input_tokens}"
puts "created: #{message.usage.cache_creation_input_tokens}"
```